A developer is moving a podcast show-notes generator, written in Java, to call Claude through a cloud platform. The setup code she is adapting refers to `GoogleCredentials`, the build can't resolve the name, and she has been guessing at imports under `com.anthropic`.

The class lives in a Google package. In a cloud platform setup with the Anthropic Java SDK, `GoogleCredentials` is in `com.google.auth.oauth2`, so the import is:

```java
import com.google.auth.oauth2.GoogleCredentials;
```

She should also check the dependencies, because a cloud platform needs its matching artifact next to `anthropic-java`, at the same version. The SDK offers `anthropic-java-vertex`, and separately `anthropic-java-google-cloud`, which is in beta and serves Claude Models on Google Cloud (Anthropic managed). She adds the one matching the offering her project uses.